To avoid waiting on fallback limits when an MCP tool call stalls, give the client its own deadline. On self-hosted workers for the Claude Managed Agents beta, a hung call to a wrapped MCP server otherwise yields no error tool result until about a minute has passed in TypeScript, or 325 seconds in Python and Go. Those delays come from backstops in the MCP SDK and in the worker. The fix is a timeout configured on the MCP client that talks to the wrapped server.